"Doesn't apply. Here's why: [reason]. No action needed." That single line is the entire gap analysis when a regulation turns out not to cover a company. The grounds given for this outcome are a wrong jurisdiction, falling below the regulation's threshold, and operating in a different sector. The wording comes from reg-gap-analysis, the skill in Anthropic's claude-for-legal privacy-legal plugin that diffs new or changed regulations against a company's current privacy policy and practice.